For Webex meetings handled inside Claude, three list tools are available: `webex-list-meetings`, `webex-list-recordings` and `webex-list-transcripts`. Alongside them are `webex-get-meeting-status`, `webex-get-meeting-summary` and `webex-manage-meeting`. These six meeting-related tools are among those provided by the Webex Suite MCP, which Claude users find in the Claude marketplace under the name Webex for Claude.